**What does the Fyxer plugin in the Claude marketplace actually do?**

Fyxer is a plugin listed in the Claude marketplace on claude.com, and its listing sums it up as "Search your inbox, and draft replies in your voice." That describes two jobs. The first is finding things in your email. The second is writing replies that sound like you. The listing also extends the search to meeting notes, so questions can cover both your inbox and your meetings. The listing page has an "Add to Claude" button for adding the plugin.